An endpoint in a generated draft looks plausible to a freelance developer, yet he cannot remember ever seeing it in Zoom's documentation. He is also puzzled that the draft's list of pitfalls misses the bug that cost him a weekend last year. Both observations match the reasons given in the contributing guide for the Zoom plugin in anthropics/knowledge-work-plugins. Technical accuracy needs human review, the guide says, because "AI may hallucinate APIs or features", meaning it may describe ones that do not exist. Real-world gotchas, the common mistakes and limitations that a skill should document, need human review because that knowledge comes "from actual development experience". His next steps follow from that: he confirms the endpoint against official Zoom docs, and he adds the pitfall he learned on the job.